**API keys for plugins** is an admin setting in **Organization settings > Capabilities**. Turning it on lets members who use Claude Science (beta) in Claude save their own API keys for the sites that plugins list. The saved keys have one limit: they work only for code that runs in the cloud.